**Q: IP Author plugin for Claude: which tool names start with "application_"?**

Seven tools in IP Author, the patent search and analysis plugin in the Claude marketplace, carry that prefix:

- `application_citations`
- `application_claim_evolution`
- `application_document_body`
- `application_filewrapper`
- `application_precedents`
- `application_response_arguments`
- `application_spec`

These make up seven of the 19 tools on the plugin's marketplace listing. The same listing says that IP Author users can inspect application file wrappers, claims, citations, specifications and response arguments. A related-sounding tool, `filewrapper_search`, is also on the list but does not use the `application_` prefix.